To check which Claude API paths carry the "not eligible" status for both Zero Data Retention (ZDR) and HIPAA under Claude Managed Agents, look at three endpoints:

* `/v1/agents`
* `/v1/sessions`
* `/v1/environments`

The product is in beta, and its sessions are stateful resources whose transcripts last until deleted. Self-hosted Managed Agents under Legacy ZDR is the exception on the ZDR side.